**`pluginTrustMessage`, `pathPattern` and policy limits in Claude Code 2.1.69**

`pluginTrustMessage` is an entry in Claude Code's managed settings, added in version 2.1.69, that appends organization-specific context to the plugin trust warning shown before installation. `pathPattern`, added to `strictKnownMarketplaces` in the same version, regex-matches file and directory marketplace sources alongside `hostPattern` restrictions. The release also extended policy limit fetching, for example remote control restrictions, to Team plan OAuth users rather than just Enterprise.